**Q: I'm porting a transcript viewer from TypeScript, where I used `forwardSubagentText`. What's the Python equivalent?**

It is `forward_subagent_text`, a boolean on `ClaudeAgentOptions` that version 0.2.140 of the Claude Agent SDK for Python added to match the TypeScript SDK's `forwardSubagentText`.

```python
options = ClaudeAgentOptions(forward_subagent_text=True)
```

The option forwards a subagent's text blocks and thinking blocks as messages in the stream. Code that consumes the stream, such as your viewer, can then render the full nested transcript, including what the subagent wrote and thought. You need 0.2.140 or later of the Python SDK to set it.